A new docketing clerk opens the morning report, sees a response date that software has calculated, and wonders whether she can put it straight on the firm calendar. If the report came from the `docket-watcher` managed agent in Anthropic's anthropics/claude-for-legal repository, the answer is no. Its README warns that computed deadlines are "leads, not calendar entries." The agent recommends a deadline, and a licensed attorney must verify it against the controlling local rule, standing order and case management order before it is docketed. The stated reason is that missing a court deadline has malpractice consequences. The agent sits upstream of the attorney's decision and does not substitute for it. The clerk should send the computed date to the docketing attorney, who confirms it against the controlling rule and books the date.